**I honestly never think about how I learn. What does the Claude Academy student course want me to figure out about that before I use AI?**

The AI Fluency for Students course covers this under "learning style and challenges", one of three areas in its self-reflection exercise of about 5 minutes, done before engaging with AI. Start with how you learn best, whether that is visual, verbal, hands-on or some other way. Next, identify which aspects of learning you find most challenging and where you typically need the most help or support. The area also asks what motivates you to learn and to persist through difficulties. This reflection prepares a reusable personal learning context document for future AI collaborations.